The Admin API's `DELETE /v1/organizations/invites/{invite_id}` acts only on a Claude Enterprise invite whose status is `pending`, and it turns off the link in the invitation email. The key needs `write:members`. An `expired` invite yields a 400. So does an `accepted` one, and the right step there is to remove the member. With the Anthropic Python SDK:

```python
client = anthropic.Anthropic()

deleted_invite = client.organization.invites.delete("invite_01QrStUvWxYzAbCdEfGhIj")
print(f"id: {deleted_invite.id}")
```